# How to follow a request-signing key through the Compliance API

The Claude Compliance API records three moments in the life of an organization's signing keys: registration, rotation and deletion. These steps assemble them into a timeline.

**1. Request the three activity types.** The `activity_types[]` query parameter filters the feed by type. It cannot be used together with `exclude_activity_types[]`.

```
GET /v1/compliance/activities?activity_types[]=platform_signing_key_created&activity_types[]=platform_signing_key_rotated&activity_types[]=platform_signing_key_deleted
```

**2. Page to the end.** A page may contain fewer activities than `limit` while `has_more` is still `true`. Stop only when `has_more` is `false`.

**3. Start from registration.** A `platform_signing_key_created` activity is logged when a new request-signing key is registered for the organization. Read the key's tagged ID from `signing_key_id`, its signing algorithm from `algorithm` (for example `ecdsa-p256-sha256`), and its backing type from `key_backing_type`, which is `IN_MEMORY` or `CLOUD_KMS`. The `status` field is the key's initial status, `ACTIVE` or `PENDING`.

**4. Link rotations.** A `platform_signing_key_rotated` activity is logged when an in-memory signing key is rotated. It names the expired key in `old_signing_key_id` and the newly created one in `new_signing_key_id`. The `key_group_identifier` ties the two together, and `algorithm` describes the new key.

**5. Close the timeline at deletion.** A `platform_signing_key_deleted` activity marks a permanent deletion. It gives the `signing_key_id`, `algorithm` and `key_backing_type` of the deleted key, along with its name in `key_name`. Of the three types, only this one includes `key_name`.